`CI_JOB_TOKEN` is the default credential for GitLab API operations in a job that runs Claude Code for GitLab CI/CD, an integration currently in beta. As an alternative, a team can create a Project Access Token (PAT) with `api` scope. When a PAT is used, it is stored as a masked variable named `GITLAB_ACCESS_TOKEN`. Adding these project credentials is the second step of the manual setup.